Not every exclusion denies a claim in the desk_agent eval's Acme Insurance manual, which is invented: EXCL-04 and EXCL-10 just trim or drop single lines of the repair estimate, whereas one that reaches the entire loss produces DENY. Household matters for EXCL-08, which spares family members sharing the named insured's address but covers relatives living elsewhere and non-family. Relationship and permission are irrelevant for a named excluded driver, who is EXCL-03. Having endorsement END-CU-22 on the policy switches off EXCL-05. All of this is step 9.2 of the Desk Settlement Procedure in Anthropic's claude-cookbooks.